**The `aws-external-anthropic` host for List Review Notices**

`aws-external-anthropic.$AWS_REGION.api.aws` is the host that serves the beta List Review Notices endpoint on Claude Platform on AWS. That endpoint lists Anthropic's compliance review notices to organizations, and its full URL there is:

```
https://aws-external-anthropic.$AWS_REGION.api.aws/v1/compliance/review/notices
```

The AWS region is written into the hostname itself, between `aws-external-anthropic.` and `.api.aws`. The shell variable `$AWS_REGION` supplies that value, and the path after the host matches the one used on `api.anthropic.com`.